**Two key incidents, one email. Why?**

When we disabled our encryption key as a test, our admins heard from Anthropic. Later our key service had an outage that broke Claude requests, and there was silence.

**Answer:** The cause decides whether anyone is told. When a Claude Platform workspace's customer-managed key (CMEK) is revoked or disabled, Anthropic usually emails the organization members who can manage encryption keys. On Claude Platform on AWS and Claude Models on Google Cloud (Anthropic managed), that email usually goes to the person who completed the organization's setup instead. When the key management service can't be reached, no one is told; the Messages API returns 503 `cmek_key_unreachable` errors. CMEK comes through Enterprise Frontier Safeguards (beta) or Enterprise Data Controls.